**Compacting only after the API rejects the conversation in Claude Code**

For an unknown model ID, Claude Code normally auto-compacts to fit the context window it assumes. You can have it hold off and compact only once the API refuses the conversation as too long. Check how your gateway handles errors before relying on this, because the refusal has to arrive as a too-long error that Claude Code can identify, and a gateway that rephrases it into unfamiliar wording prevents the recovery. This behavior is for unrecognized IDs, and it is switched on with `CLAUDE_CODE_DISABLE_UNKNOWN_MODEL_WINDOW_ENFORCEMENT=1`.